For three weeks, Samuel's music shop sold none of its most popular guitar strings, and he wonders whether customers lost interest. His shelf was empty during those same weeks. The inventory-planner skill in Anthropic's Small Business plugin looks for exactly this pattern as one of the data quality checks that it runs before any math: zero-sales stretches that coincide with zero stock. Its rule for them is short: "These are stockouts, not demand." The three quiet weeks therefore count as a period when Samuel had nothing to sell, and they are not read as a sign of what customers wanted. The skill reports such stretches and covers the topic further in its reference file `velocity_and_reorder.md`.